**How an MCP connect URL confirms the user**

The connect URL is a page on a web-accessible Model Context Protocol (MCP) server, like `https://mcp.example.com/connect?...`, that a URL mode elicitation asks the user to open before a third-party OAuth flow. In the non-normative example of MCP version 2026-07-28, the page checks that the visitor has a valid session cookie and that the cookie is for the same user who was using the MCP client to generate the elicitation. One way to do so is to compare the authoritative subject (`sub` claim) from the MCP server's authorization server with the subject from the session cookie.